Claude Code hooks are user-written shell commands that fire on session events, and they execute in the user's local environment with the user's own permissions. A hook receives information about the event that triggered it through stdin. It communicates its result back to Claude Code through exit codes and stdout. Anthropic notes that this arrangement gives precise control over Claude Code's behavior without any modification to the tool itself.